The aging report template in the reconciliation skill of Anthropic's finance plugin is a table with one row per reconciling item, that is, per outstanding difference found in an account reconciliation. It has eight columns: Item #, Description, Amount, Date Originated, Age (Days), Category, Status and Owner. The template shows them with a placeholder row:

```
| Item # | Description | Amount | Date Originated | Age (Days) | Category | Status | Owner |
|---|---|---|---|---|---|---|---|
| 1 | [Detail] | $X,XXX | [Date] | XX | [Type] | [Status] | [Name] |
```